**Does deleting a Claude Tag Bundle credential ever return a 409? My client only handles 400 and 403 so far.**

Yes, so add a branch for it. The Claude API's beta Delete Bundle Credential endpoint (`DELETE /v1/organizations/claude_tag/bundles/{bundle_id}/credentials/{credential_id}`) can respond with HTTP status 409 and the error code `slack_channel_set_up_settings_conflict`. You will find that string in the response body at `error.details.error_code`, the same field that carries the endpoint's 400 and 403 codes. Among the endpoint's own error codes, it is the only one paired with 409. A default case is still worth having, because the Claude API's general HTTP errors can be returned by this method too.